# Decision guide: resending messages when a sandbox does not start (beta Bedrock API)

Two requests in the beta Bedrock API are affected when a session's sandbox does not start: Create Session (`POST /anthropic/v1/sessions`) when it includes `initial_events`, and Send Events (`POST /anthropic/v1/sessions/{session_id}/events`). What happens depends on the session's S3 setup. Here an "S3 resource" means an `s3_mount` or `s3_object` resource.

**If the session has an S3 resource and you called Create Session with `initial_events`:** the request tries to start the sandbox and does not wait for it. A sandbox that fails to start does not prevent the session from being created. The messages that the session accepted in `initial_events` are kept, so do not send them again.

**If the session has an S3 resource and you called Send Events:** this request does not wait for the sandbox either, and it still succeeds when the sandbox does not start. Accepted messages are kept here too, so do not resend them.

**If you need to find what went wrong in a session with an S3 resource:** look at its `session.error` events. They report a failed mount or copy, or a `working_directory` that cannot be created, and they can report other causes as well.

**If the session has no S3 resource and no S3 skills folder:** expect the request itself to be able to fail. Both Create Session with `initial_events` and Send Events can wait for the sandbox and fail if it does not start.

A successful response in a session with an S3 resource therefore does not show that the sandbox is running.